**Q: I've built immersive Zoom apps before, where I positioned things in CSS pixels. I gather camera mode measures against the virtual camera frame instead. Correct?**

Correct. The two modes of the Zoom Apps Layers API use different coordinate spaces. Immersive mode works in CSS pixels. Camera mode works in raw pixels based on the `renderTarget`, which is the virtual camera frame size and defaults to 1280x720.

The camera mode example in the partner-built Zoom plugin's zoom-apps-sdk skill reads those dimensions from `config`, the object returned by `zoomSdk.config()`, and falls back to the defaults:

```javascript
const rtWidth = config.media?.renderTarget?.width || 1280;
const rtHeight = config.media?.renderTarget?.height || 720;
```

It then passes these values as `width` and `height` to `drawParticipant` and `drawWebView` to fill the camera frame.